Weeks after a migration, one long-running session of a telecom's network-diagram agent is stuck without a sandbox. Its old sandbox was deleted, and no replacement arrives.

The cause traces back to the move of self-hosted Claude Managed Agents to the Agent Sandbox `v1beta1` API on GKE. Step 6 of that move loops over `pvc,secrets,pods,services` and updates their owner references. An admission policy, a cluster rule that can reject changes, refused the Secret edits, so the team omitted `secrets,` from the loop. That is the supported workaround, and it comes with a lasting chore.

Whenever a sandbox from before the move is deleted, the Secrets whose names start with `<sandbox-name>-nonce` must be deleted as well. Otherwise, that sandbox's session can't get a new sandbox, which matches this symptom. The team adds the Secret cleanup to its routine for every pre-move sandbox.